**Q: The Claude API returns `issuer_id` when I update a federation rule, so I can move the rule to another issuer by sending a new value, right?**

No. `issuer_id` is immutable, and Update Federation Rule (`POST /v1/organizations/federation_rules/{federation_rule_id}`) cannot change it. A federation rule binds an external OIDC identity to Anthropic, and the `FederationRule` response identifies the rule's issuer with two fields:

```json
"issuer_id": "issuer_id",
"issuer_name": "issuer_name"
```

Those values are the placeholders from the example response. Neither field is among the endpoint's body parameters, which are `applies_to_all_workspaces`, `attributes`, `description`, `match`, `name`, `oauth_scope`, `target`, `token_lifetime_seconds` and `workspace_id`.